Inappropriate language, or other behavior that is deemed unprofessional or unwelcome, brings a written warning delivered privately by community leaders. That warning makes clear what the violation was and gives the reason the behavior was inappropriate, and the person may also be asked to apologize publicly. In the Code of Conduct of the GitHub repository anthropics/claude-tag-plugins, this response is the first of four enforcement levels and is named Correction.